# Decision guide: does this job call for a custom Claude skill?

A custom skill is a folder of instructions that Claude loads when a task matches the skill's description. Four questions help sort out whether it fits a given need.

**Does Claude do this task for you repeatedly, and should it come out the same way each time?** Write a skill. The clearest sign is that you keep giving Claude the same corrections. Typical candidates are a report format that your team uses, a review checklist, a procedure with several steps, and work that only comes out right with a reference file or a script.

**Will you do this once?** Skip the skill and describe what you want in the conversation.

**Do you need live data from another service?** An MCP connector provides that. A skill can't reach the service itself, although it can tell Claude how to use a connector.

**Should the instruction apply in every conversation?** Put it in your personal preferences or project instructions. A skill loads only when a task matches it, so it's the wrong home for guidance that must always be in effect.

| Need | Where it belongs |
| :- | :- |
| The weekly report laid out in the team's format | Custom skill |
| A single rewrite of one email | The conversation |
| Current records from another service | MCP connector |
| A writing preference for all conversations | Personal preferences or project instructions |